Requiring students to show their work before they get help is an educational policy that holds only if the AI tutor enforces it. For Pensive, which builds AI teaching assistants for universities, instruction following was therefore essential to academic integrity, beyond any performance metrics. Co-founder Yoonseok Yang's claim was that Claude models follow instructions better than other models. He spoke of Claude models in general; Anthropic's case study on Pensive names Claude 3.5 Sonnet and Claude 3.7 Sonnet.